An agent that calls tools and keeps its conversation in message threads has two sets of extra rules to learn before it starts resuming paused Claude turns. The reason is visible with tools: a turn spread over several responses can have tool calls in earlier responses, not just in the one that stops with `tool_use`. A response can also pause inside a tool block, which then appears in `incomplete_content` with a type such as `incomplete_tool_use`. Both sets of rules belong to Resumable Messages, in beta on the Claude API with the header `resumption-2026-10-08`.